Between centrifuge spins and cell passages, Mei rarely has more than ten free minutes in a row. She has given up on online training before because the videos ran for an hour at a time.

AI Fluency for Scientists, a beta course on Claude Academy, is built in pieces small enough for gaps like hers. Every lesson lasts between 2 and 7 minutes, and most of them are hands-on exercises done in Claude. If Mei completes one module each weekday, she finishes the whole course in about eight weeks. A quiet ten-minute slot, such as her first coffee or an incubation, covers a lesson. Should she miss a day, she simply continues from where she stopped.